# Decision guide: reading a 4xx from the organization webhooks Admin API

Organization webhooks (beta, Claude API) are managed with requests under `/v1/organizations/webhooks`. Each endpoint is a URL that receives the event types in its `enabled_events` list. When a request is refused, the status code tells you where to look.

**If you get `400`, read the message and check three areas.**

- The request body: the `url` may violate the endpoint field rules, or a create request may name no event types. The message states the fault in both cases.
- The event list: an entry in `enabled_events` may be a type these endpoints don't accept, and the message then gives the accepted types.
- The organization: it may lack a default workspace, or the request may push it past 32 endpoints.

**If you get `403`, look at the role.** The account's role is missing a permission that the request needs, and the error identifies that permission.

**If you get `404`, don't assume the endpoint is gone.** Five causes share this code:

1. The `anthropic-beta: webhooks-2026-10-07` header is absent. The SDK and CLI add it automatically, so suspect this first in hand-built HTTP calls.
2. Organization webhooks haven't been turned on for your organization.
3. HIPAA readiness is enabled on the organization, which rules the feature out.
4. The credential is of a kind these requests don't accept.
5. No endpoint in your organization has that `webhook_endpoint_id`.

An unaccepted kind of credential gives `404`, while a role without the needed permission gives `403`.

**If you get `409`, find out what collided.** Either two enabled endpoints would have the same URL, or a concurrent request changed the organization's endpoints. Send the request again in the second case.